**Q: I'd love to give our agents a little notes panel that keeps separate notes for each engagement. Does the Zoom plugin for Claude have anything like that among its Contact Center scenarios?**

It does. The first high-level scenario in the `build-zoom-contact-center-app` skill is an agent side-panel app that stores notes per `engagementId` and survives context switching. The skill is the Zoom Contact Center reference in the partner-built Zoom plugin of the anthropics/knowledge-work-plugins repository.

Two other scenarios on the same list are browser chat/video campaigns launched from web tags, and a native mobile customer app for chat, video or scheduled callback. For details on these scenarios, the skill points to the file `scenarios/high-level-scenarios.md` in its folder.